**Q: In my Edit permission rules, `/output` means the folder inside my project. I used `/output` in the sandbox's `allowWrite` and it points somewhere else. What did I miss?**

Claude Code uses two different path syntaxes. Read and Edit permission rules treat `//path` as absolute and `/path` as project-relative. The `sandbox.filesystem` lists follow standard conventions, where a single leading slash is absolute: `/tmp/build` is an absolute path, and your `/output` refers to the filesystem root.

For a project-relative sandbox path, write `./path` in the project's `.claude/settings.json`:

```json
{
  "sandbox": {
    "filesystem": {
      "allowWrite": ["./output"]
    }
  }
}
```

That entry resolves to `<project-root>/output`. The `//path` form also works as an absolute path in sandbox lists.